Devon, a second-year law student, wants to save his busy professor some effort by configuring the clinic's new AI tool himself over the weekend.

The tool is Anthropic's `legal-clinic` plugin (repository anthropics/claude-for-legal), and its `cold-start-interview` skill does not allow this. Setup can only be run by the clinic's supervising attorney, who must be licensed and supervising students under the jurisdiction's student practice rule. When the user answers that they are a student, staff member or administrator, Claude is told to stop the interview and not proceed. It explains that setup writes the clinic's governing context, including the supervision model, client-data rules and ethical preconditions, and must be done by the attorney accountable for the work.

Devon's professor runs the setup:

```
/legal-clinic:cold-start-interview
```

Devon onboards each semester with the student command:

```
/legal-clinic:ramp
```